The `sim_finalize` prompt of the Clinical Trial Forecast skill, in the anthropics/life-sciences repository, declares the accepted model frozen. Claude is told not to edit `simulate.py`, which holds the Monte Carlo simulation, or `params.json`, which holds its parameters. If extra per-simulation records are needed, Claude is to write a separate script, `finalize.py`, that imports or re-runs the model using the same seed and the same `n_sims`, the number of simulations.